**The GitLab Plugin for Claude Code: Scope and Design**

The Claude plugin marketplace lists a plugin named GitLab, described as a GitLab DevOps platform integration. It connects Claude Code directly to a user's GitLab instance. With that link in place, five parts of GitLab can be managed from inside the Claude Code workflow: repositories, merge requests, CI/CD pipelines, issues and wikis. A merge request is a proposal to merge one set of code changes into a branch, and a CI/CD pipeline is a project's automated sequence of continuous integration and delivery jobs.

The marketplace listing names key capabilities that correspond to these five areas. For source code, the plugin supports browsing and managing Git repositories. For code review, it covers both creating merge requests and reviewing them. On the pipeline side, the listed capability is viewing pipeline status and job logs. Project tracking is handled through managing issues and milestones, and documentation through working with project wikis.

The connection itself runs through GitLab's official MCP API, where MCP stands for Model Context Protocol. According to the listing, this interface gives the plugin reliable, native access to the platform. That wording is the listing's own characterization of the integration.

Taken together, a developer working in Claude Code can look through a repository, review a merge request, read the log of a pipeline job, update an issue and edit a wiki page, with each of these actions reaching GitLab through the same official MCP API.